**Q: Quick history question for a write-up I'm doing: when did the Anthropic TypeScript SDK first get prompt caching, and when did it start supporting browsers?**

Both happened in August 2024, a week apart. Version 0.26.0 of the Anthropic TypeScript SDK (`anthropic-sdk-typescript`), released on 2024-08-14, added prompt caching as a beta, and it also added streaming helpers to the client. Version 0.27.0, released on 2024-08-21, added client support for browser usage.

For your write-up, keep the beta label on the 0.26.0 entry, because prompt caching was introduced as a beta at that point. Browser support belongs to 0.27.0, not to the prompt caching release.